**Good news, Anthropic approved our application for one of its verification programs! I assumed everyone in our Claude org could start using it right away, but it doesn't look that way. Did something go wrong?**

Probably not, because approval alone doesn't give anyone access. After your organization applies and is approved for a verification program, Anthropic issues what it calls a "program" or "grant" to the organization as a whole. Before it can be used, you must assign it to a group of people within the organization.

On Claude Enterprise plans, that assignment happens through a custom role that carries the grant and is assigned to groups of members. An Owner or Primary Owner needs to assign the grant.